Following a tutorial, Kwame types a slash command into his interactive Claude Code terminal session and gets `Unknown command`. He starts guessing variations of the name, one after another.

There is a shorter route. `Unknown command` means the `/` name matched no command in this session, and nothing was run. If the message ends with a suggestion, as in `Unknown command: /hepl. Did you mean /help?`, he can run the suggested name. Without one, he can type `/` followed by part of the name, and the menu shows what is available in the session.

Suppose the command is documented, spelled correctly, and still reported as unknown. Kwame should then check its row in the Claude Code commands reference for the requirement it names. A command can exist yet be unavailable in a session because a condition such as platform, plan or authentication method isn't met.